**How to Repair a Baseline Score Using Only Stored Results**

A baseline is the eval result for a Claude-powered app before any tuning. In the `/claude-api hillclimb` workflow every later round is compared with it, so its errors are fixed before round 1. The steps below work from what the eval runner already saved.

**Step 1: Sort the zeros.** Go through every case that scored zero, without sampling. Open the per-case error field or the errors sidecar, whichever place the runner uses to record failures. Label each zero as a harness error or as a grader verdict. Take the harness-error cases out of the scored denominator.

**Step 2: Read the bottom of the ranking.** Choose a handful of the lowest-scoring cases and read three things for each: the model's actual output, the judge's reasoning and the expected value. Decide whether the judge graded fairly and whether the ground truth is right. A wrong rubric or expected value that survives this step sends each round looking for a harness fix to a measurement error.

**Step 3: Correct and re-grade.** Fix any faulty rubric or ground truth, then re-run the judge on the stored transcripts. The baseline is re-graded in place, and the model under test is not called again.

**Step 4: Rebuild the headline number.** Compute the figure you will report from the per-instance values in `results.jsonl`. Do not copy an aggregate field from a manifest. A sum stored where a mean belongs, or a similar aggregation mixup, yields a phantom result that looks exactly like a breakthrough until someone checks it by hand.